After drafting a workshop concept with AI, a training manager has three follow-ups. She wants to keep editing the deck, let her whole team comment on the idea early, and turn parts of it into finished materials.

Three Claude Design partners have described connections that fit. Gamma said anything designed in Claude can move straight into Gamma, "fully editable," and that it built the connection with Anthropic. Miro said connecting with Claude Design means a concept can land early on its shared canvas, ready for the whole team to refine and build on together. Canva said users turn an initial prompt in Claude Design into "real, usable work" inside Canva's AI and design platform.

Gamma, Miro and Canva are all on Anthropic's list of connectors, which send work from Claude Design to other apps. The manager could send the deck to Gamma, the concept to Miro, and the materials to Canva.